Text that a PHP program already holds in a variable can go to the Claude Files API without a file handle. The upload carries the data together with a filename and a content type:

```php
use Anthropic\Core\FileParam;

$file = $client->files->upload(
    file: FileParam::fromString($content, 'name.txt', contentType: 'text/plain'),
);
```

In this call `$content` is the data, `'name.txt'` is the filename and `'text/plain'` is the type. It runs on Anthropic PHP SDK 0.43.0 or later with no beta header. The helper for this in-memory case is `FileParam::fromString()`.